**Isn't generative AI basically a smarter search engine? What makes it "generative"?**

A search engine finds material that already exists, and many other kinds of AI analyze existing data. Generative AI does something different: it creates new content, which can be text, images or code. Claude Academy's AI Fluency for K-12 Educators course defines it this way, as AI that produces something new rather than just retrieving or analyzing what is already there. When a teacher asks Claude to explain fractions for a 2nd grader, the explanation is written in response to that request. Thinking of generative AI as a creator of content rather than a lookup tool is the first step toward understanding its strengths and its mistakes.